Recording that an agent ran a search and got three hits back does not use the assistant or user role in a hillclimb transcript. The Claude API skill's state schema (v2) sets tool activity apart from `"system"`, `"user"` and `"assistant"` entries: arguments and outputs are pretty-printed into the `content` string, and the tool can be named in the optional `name` field. The request is a `Turn` with role `"tool_call"`, and the response is one with role `"tool_result"`.